A coverage-oriented code-review prompt for Claude Opus 4.8 aims to get every finding reported, and it can include two supporting elements. One states the trade-off: surfacing a finding that is later filtered out beats silently dropping a real bug. The other requests a confidence level and an estimated severity per finding, which lets a downstream filter rank them.

```text
Your goal here is coverage: it is better to surface a finding that later gets filtered out than to silently drop a real bug. For each finding, include your confidence level and an estimated severity so a downstream filter can rank them.
```